"What is happening with this coin right now?" a hobbyist investor wonders over breakfast. He has holdings on Arbitrum and BNB Chain, plus some Bitcoin, and he wants answers based on current blockchain activity.

The Nansen plugin, listed in the Claude marketplace, brings crypto and blockchain intelligence into Claude. With it, he can ask about a token, about a wallet, or about what Smart Money is doing, Smart Money being one of the participant groups that Nansen follows. According to the plugin's listing, Claude answers with live Nansen onchain data across major chains, including Ethereum, Solana, Base, Arbitrum, BNB Chain, Hyperliquid and Bitcoin. All three of his networks are named there. He signs in with his Nansen account and types his question in the conversation; the data tools behind the answer use Nansen API credits.